The header value `managed-agents-2026-04-01` switches on eleven features of the Claude Managed Agents beta: Agents, Environments, Sessions, Events, Session Resources, Session Threads, Outcomes, Multiagent, Vaults, Credentials and Deployments. Memory Stores are missing from that list on purpose. Memory store endpoints take a different beta header, `agent-memory-2026-07-22`, and a memory store request that carries both headers is rejected with a 400.